**What does `approve_each_round` switch?**

*Saw it in the state file for `/claude-api hillclimb`.*

```json
"approve_each_round": false
```

It records who gates each change in an eval hill-climbing loop, the cycle of running an eval, changing the app and running it again. The choice is made during plan approval and saved in `_state.json`. Under the default, which the value above reflects, Claude applies each round's change itself and you review the result afterward. The alternative moves your review earlier: you are shown each round's diff and answer yes or no before that round runs. Either way, the overall plan needs your clear approval before any file is touched.